# Troubleshooting questions after updating to Claude Code 2.1.352

**Why does Claude Code warn me about `CLAUDE_CONFIG_DIR` at startup?**
The value starts with `~`. Claude Code does not expand that character in `CLAUDE_CONFIG_DIR`, so each project gets its own config folder. Version 2.1.352 added the startup warning for this case.

**Why does scrolling in fullscreen feel different?**
If the terminal is Terminal.app, Ghostty or Rex, fullscreen scroll acceleration has been off by default since 2.1.352. To restore it, set `wheelScrollAccelerationEnabled` to `true`.

**An ask rule covers my recursive delete. Why did auto mode block it without showing that prompt?**
This is a change in 2.1.352. When auto mode's safety check flags a recursive delete, auto mode blocks it even though an ask rule covers the command. The change applies where you can allow a blocked command. After you allow a retry, the ask rule's prompt opens.

**What changed about search on Windows?**
Grep and Glob became faster because Claude Code now reuses one search process. The improvement includes sessions on Bedrock, Vertex and Foundry.

**Can I opt out of that Windows change?**
Yes. Have `rg` on `PATH` and set:

```
USE_BUILTIN_RIPGREP=0
```